Priya runs platform engineering at a logistics firm. A build bot, registered as a service account, belongs to the staging workspace with too few permissions, and she wants to raise them in place.

The Claude API handles this with the Update Service Account Workspace Member endpoint, whose purpose is to change a service account's role in a workspace. It is a `POST` request to a path that names both the workspace and the service account:

```
POST /v1/organizations/workspaces/{workspace_id}/service_accounts/{service_account_id}
```

Priya puts the new role in the JSON body as `workspace_role`. She authenticates with an OAuth access token carrying the `org:admin` scope, since Admin API keys are not accepted here. The membership must be an explicit one, and neither the workspace nor the service account may be archived.